Writing tests for a cleanup script, a developer at a recipe-app studio needs a realistic fake reply for the moment a network rule for Claude is removed. Her first draft copied the whole rule and looked for a field named `id`.

The rule is a domain entry in a Claude Tag Bundle, an entry that allows or blocks Claude's requests to the hosts it names. When the Claude Tag API (beta, Claude Enterprise organizations only, beta header `experimental-claude-tag-2026-10-21`) deletes one, it answers with a short confirmation:

```json
{
  "type": "bundle_domain_deleted",
  "bundle_domain_id": "apr_01Tk7mWb4XcQ9dF2yLs8Vn3e"
}
```

Her script should check that `type` is `bundle_domain_deleted` and take the deleted entry's ID from `bundle_domain_id`. In the Python SDK, that value is `deleted.bundle_domain_id` on the object that the delete call returns. The deletion itself can widen Claude's access if the environment allows what the entry stopped.